Code that matches RBAC groups across chat project reports from the Claude API needs an identifier that does not go missing. The display name in `rbac_group_name` is unsuitable, because it becomes null for a deleted group or one whose name could not be resolved. The stable key is `rbac_group_id`. Get Chat Project Usage, available to Claude Enterprise organizations with a `read:analytics` key, includes that field only for requests grouped by it. Likewise, a member's `user_id` shows up only after grouping by `user_id`.

```
GET /v1/organizations/analytics/apps/chat/projects?group_by[]=user_id
```